An app that needs only the sound of a recorded Zoom meeting should pick the audio-only file, which has the extension .m4a and the file type M4A. When the picture is wanted, in either active speaker or gallery view, the file to take is the video recording, a .mp4 file of type MP4. Both descriptions come from the file types table in the Zoom plugin's Recording & Transcription guide (anthropics/knowledge-work-plugins).